Noor's analytics backend builds the Anthropic client in six places, each with copy-pasted settings that differ only slightly. She wants a tidier way to vary client options, and she is checking whether the library can handle a different base address per endpoint.

The client in the Anthropic TypeScript SDK (anthropic-sdk-typescript) gained features for both concerns in 2025. Version 0.50.0, released on 2025-05-09, added the `withOptions` helper. Version 0.55.0, released on 2025-06-24, added support for endpoint-specific base URLs. A base URL is the root address to which requests are sent.

Noor turns to `withOptions` for the repeated settings, which requires 0.50.0 or later. Endpoint-specific base URLs came five releases afterward, so she sets 0.55.0 as her minimum version to have both.